Setting up a new Ubuntu workstation, a data engineer asks Claude Code to sign him in to his cloud tools. The login command finishes with no complaint. Later he finds that he isn't logged in and that no credentials were saved.

Claude ran the login under Bash sandboxing, which puts Claude's shell commands in a sandbox and hides certain folders, such as the credential folder `~/.aws`, by default. On Linux and WSL2, a file that a sandboxed command writes into a hidden folder can be discarded without an error, so a login can look successful and leave nothing behind.

Login commands should be run outside the sandbox, so he signs in from his own terminal. Sandboxed commands still won't see the saved credentials by default. For `aws` or `vault`, he adds the tool's location to `filesystem.allowRead` in user settings, which lets any sandboxed command read it.